**Q: So frustrating: my MCP server definitely declares `ui.resourceUri` on a tool, yet in my TypeScript Agent SDK app `_meta.ui` contains nothing but `visibility`. Where did the URI go?**

That symptom means the `ui` object your server sent failed one of Claude Code's checks, so it was reduced before reaching the `tools` entry in `McpServerStatus`. To find the cause, look at the `_meta` in your server's `tools/list` response and compare it against the checks. Confirm that `resourceUri` is a string starting with `ui://`. Confirm that `visibility`, if present, lists only `"model"` and `"app"`. Finally, serialize the whole `ui` object as JSON and confirm that it is at most 4,096 characters. When all three pass, `ui` reaches your application unchanged. `_meta` on these entries requires Agent SDK v0.3.280 or later.